A user who returns to check an electricity or broadband bill in a Claude chat will find previously checked bills already saved, and a user who wants to see past payments has a history to consult. Each paid bill remains in that history along with the amount, the date and the time. Both features belong to MyBills AI, the Claude marketplace plugin for household bills in India.